Datacurve's DeepSWE benchmark (arXiv:2607.07946, 2026) was one of the places where Anthropic tested pairing two models: an executor that does the coding work and an advisor that it consults. With Claude Sonnet 5 running at low effort as the executor, adding an advisor lifted the score by 23 points compared with that executor unassisted. Each pairing got two runs, on August 7, 2026. The consultations went through a client-side advisor loop, not the Claude Platform advisor tool, although the accounting was identical and advisor tokens were metered on every request.